**I keep seeing "dreams" mentioned alongside memory stores in the Claude API. What is a dream, actually?**

A dream is a background job in the Claude Dreams API. It reads a memory store together with past sessions, and from those it writes a reorganized version of that memory store. The job is asynchronous, so the result doesn't arrive inline. You look the dream up by its ID with `GET /v1/dreams/{dream_id}` to see its status, its output memory store and the tokens it used. In API responses a dream appears as a `BetaDream` object with `"type": "dream"`. Keep in mind that the Dreams API is in research preview, and its request and response shapes may change without the deprecation period that stable endpoints get.